A `moved` block in an Anthropic Terraform provider configuration changes a resource's address but not its type. Trying to use one to turn an `anthropic_workspace` into an `anthropic_beta_workspace` stops the plan with `Unable to Move Resource State`. That particular change has its own procedure, which is listed on the `anthropic_beta_workspace` reference page in the Terraform Registry: https://registry.terraform.io/providers/anthropics/anthropic/latest/docs/resources/beta_workspace.